Every AI-assisted action is recorded in an AWS CloudTrail audit log, customer data is never used to train models, and nothing is sent out to external systems. These three conditions follow from running the work entirely within the customer's own AWS account, which is how Anthropic's case study describes the operation of Caylent Accelerate, Caylent's Claude-based delivery system.